One credential currently serves two jobs at a car-rental company: an agent answering messages from anonymous website visitors, and an agent that adjusts fleet pricing. The developer wants a problem in the first job to stay out of the second.

These workloads have different trust levels, and on Claude Managed Agents (beta) they belong in separate workspaces. Each workload should be limited to a single workspace. The preferred method is a Workload Identity Federation rule enabled only in that workspace. Where federation is not an option, use an API key scoped to that workspace. A shared credential defeats the separation, because a workload with access to several workspaces can act in any of them.

Claude Models on Google Cloud (Anthropic managed) differs: an IAM role covers every workspace in the Google Cloud project, so such workloads need separate projects there.